**Q: If I ask Claude Design for five screens, do they just show up as a stack of pictures in the chat? I'd like to see them laid out together.**

They don't arrive as pictures in the chat thread. A Claude Design design opens beside the conversation, on a canvas that you can pan and zoom. Each screen sits on its own artboard, which is the screen's separate area on that canvas, so five screens give you five artboards. You can zoom out to see them together, zoom in on one, and pan from one to the next. Because the canvas sits next to the conversation, you can keep talking to Claude while looking at the screens.